**What does the Claude button's background change to on mouse-over, and what is it at rest?**

Hovering turns the light button from `#FFFFFF` to `#F5F4ED`, and the dark button from `#141413` to `#262624`. The text color holds steady in both states: `#141413` on the light version and `#FAF9F5` on the dark one.

| | Light | Dark |
| --- | --- | --- |
| Background | `#FFFFFF` | `#141413` |
| Background on hover | `#F5F4ED` | `#262624` |
| Text | `#141413` | `#FAF9F5` |

The "Sign in with Claude" and "Link your Claude organization" buttons use identical values, and you may not change them. Both belong to Claude Platform OAuth, a Beta Service: prerelease software that can change during the beta and might not be suitable for production use.